**Naming rule for the `agent.thread_message_*` events**

`agent.thread_message_sent` and `agent.thread_message_received` are the cross-thread message events of Claude Managed Agents (beta) multiagent sessions, where a coordinator agent delegates to subagents that each run in their own thread. Both names describe the message from the position of the thread whose stream delivers the event. The coordinator is that thread only on the primary stream, the session-level event stream. There, `_sent` means the coordinator issued a task or follow-up, and `_received` means an agent sent the coordinator a report or a question. Those two readings do not carry over to a subagent's stream.